**Holding model capability assumptions steady behind a gateway**

An administrator may want Claude Code to treat a model's context window, effort parameter, and adaptive reasoning the same way before and after an upgrade. The risk comes from model IDs the installed version doesn't recognize, like an alias named `prod-opus` at the organization's LLM gateway, which relays requests to a provider. There are two fixes for a gateway deployment. One is to have the gateway route Anthropic model IDs. The other is to map the Anthropic model ID to the alias by adding an entry in `modelOverrides`.